**Which models does the scvi-tools skill suggest for RNA velocity, and for datasets from different technologies that have strong batch effects?**

For RNA velocity, the decision tree in the scvi-tools skill of Anthropic's bio-research plugin recommends veloVI, and the workflow lives in `references/rna_velocity_velovi.md`. The skill gives veloVI's primary use as transcriptional dynamics. For strong cross-technology batch effects, the tree recommends sysVI, documented in `references/batch_correction_sysvi.md`. The skill describes sysVI's main use as system-level batch correction. The condition on sysVI is worth keeping in mind, since the same tree sends general scRNA-seq integration to scVI or scANVI and points to sysVI when batch effects across technologies are strong.